Under the stdio transport of the Model Context Protocol (MCP), the client launches the MCP server as a subprocess. The two then exchange their JSON messages through standard input and output streams. One condition limits where this arrangement applies: the stdio transport works only when the client and the server run on the same machine.